**Do I need a cleanup job for the memory folders that build up on my worker host after each session?**

The worker does that cleanup in the normal cases. A self-hosted worker for Claude Managed Agents (beta) creates the memory store directories, found at `/mnt/memory/<store>/`, at the moment it claims a session. It deletes them at two points: when it finishes with that session, and when you stop the worker gracefully.

The deletion reaches only the local copies on the host. The memories themselves remain in the memory store. So a directory's lifetime runs from the worker's claim to its finish or graceful stop, while the store and its memories continue past it.